The full name of a tool from a Claude Code plugin's Model Context Protocol (MCP) server shows which plugin and which server supply it. In `mcp__plugin_asana_asana__asana_create_task`, the example given by the plugin-dev mcp-integration skill, both the plugin and the server are named `asana`. Tools receive such a prefix automatically, and the general pattern is `mcp__plugin_<plugin-name>_<server-name>__<tool-name>`.